Recipients of GPL-licensed software do not lose their licenses when the person who gave them copies or rights has their own rights terminated. That person, however, cannot regain access through section 10's automatic licensing of recipients: with rights terminated and not permanently reinstated, they do not qualify for new licenses to the same material. Both rules belong to section 8, "Termination," of the GNU General Public License v3.0, which the anthropics/skills repository prints in its THIRD_PARTY_NOTICES.md as the license covering FFmpeg 7.0.2.